Flint, a website-building plugin in the Claude plugin marketplace, carries out edits by running background agents. These agents make the changes to sites that are managed by Flint. The plugin monitors the agents' progress while they work, and it returns preview links when the edits are complete. The sites in question are the user's Flint-managed sites, which are built with Flint's AI website builder.